# Design note: self-hosted Claude Managed Agents on Microsoft Foundry and Legacy ZDR

**Context.** With self-hosted Claude Managed Agents, your own server makes the model calls. This note covers the case in which those calls go to Claude through a Microsoft Foundry resource, and asks when legacy zero data retention (Legacy ZDR), one of Anthropic's data handling arrangements, applies to them.

**The deciding condition.** Coverage depends on the Azure subscription that holds the Foundry resource. If Legacy ZDR is enabled for that subscription, the server's model calls are covered just as any other Foundry call is.

**What Anthropic sees about the account.** Every Foundry call comes with Azure account identifiers that Microsoft supplies to Anthropic. They include the Foundry resource the call went to, the subscription, and the tenant.

**Limits that the design inherits.** Because the server's calls are treated like other Foundry calls, the usual scope applies:

- Legacy ZDR reaches the features that Anthropic's feature eligibility table marks as eligible, and Anthropic publishes a list of exclusions.
- Eligibility and availability are two checks. Foundry's feature support list shows which eligible features Foundry offers.
- Covered Models are models with a 30-day data retention requirement, which is lifted only for customers who qualify to use them with zero data retention. Ask the Anthropic account team about qualifying, even if the subscription already has Legacy ZDR.

**If the team accepts 30-day retention.** The procedure for using Covered Models on Foundry is in the support.claude.com article "Data retention practices for Covered Models". The Claude Console steps are not the ones to follow.